**We're evaluating a Tier 2 MCP SDK. What is it actually on the hook for?**

SEP-1730, the Model Context Protocol (MCP) proposal created on 2025-10-29, describes Tier 2 as a "commitment to be fully supported". On protocol coverage, a Tier 2 SDK must pass 80% of the conformance tests and implement new protocol features within six months. On maintenance, it needs active issue tracking and management, plus at least one stable release.

For your evaluation, that means up to a fifth of the conformance tests can fail, and a new protocol feature can take as long as half a year to arrive, while the SDK still meets these Tier 2 criteria.